A florist who commissioned an online ordering site leaves a Claude Fable 5 agent working overnight. The developer wants the morning message to make sense to someone who last looked twelve hours ago.

After many tool calls, Claude Fable 5's text can become hard to follow. A readability addendum in the prompt treats the final message after unattended work as the user's first look at it. The message opens with one sentence on the outcome and explains the one or two things needed from the user as if new. Vocabulary built up during the work is dropped unless re-introduced. Part of the wording reads:

```text
Write complete sentences. Spell out terms. Don't use arrow chains, hyphen-stacked compounds, or labels you made up earlier. When you mention files, commits, flags, or other identifiers, give each one its own plain-language clause.
```

Where short and clear conflict, the addendum tells the model to choose clear.